**Why a mod's interface isn't drawn at all**

Claude Code declines to draw a mod's element tree when it's too deep or too large. The triggers are nesting beyond 32 levels under the root, more than 20,000 elements and text children, `Image` data above 2 MiB of PNG or RGBA bytes in total, or more than 262,144 `Raster` cells (columns multiplied by rows, summed over every `Raster`). Splitting content among the rows above the prompt doesn't add room, because their elements, cells, and image bytes are totaled together. These are the one-tree limits for what `ui.render` returns.